Kofi's agricultural analytics startup runs on Google Cloud. While filling in a request to register the company's bucket with Anthropic, he has two identifiers for the same project in his notes, an ID and a number, and isn't sure which one to paste.

He needs the number. Create External Storage, the Claude API's beta endpoint `POST /v1/organizations/external_storage` (send `efs-2026-10-01` in `anthropic-beta`), registers a bucket in the organization's own cloud account. For Google Cloud Storage, `provider_config` takes `type: "gcp"`, `bucket_name`, `project_number` and `region`. The `project_number` is the project number, not the project ID, of the Google Cloud project that holds the bucket, and it is sent as a string.

```json
{
  "provider_config": {
    "type": "gcp",
    "bucket_name": "cropwatch-inference",
    "project_number": "123456789012",
    "region": "us-east5"
  }
}
```

Kofi replaces the sample number with the one belonging to the project where `cropwatch-inference` lives.